**Pre-launch checklist: verifying sign-up from your connector**

Run this list after deploying your changes to a test server. It applies to signing in with Claude, a beta service, in the flow where new users sign up for your product while adding your connector.

*Have ready*
- [ ] Your browser isn't logged in to your product.
- [ ] Your Claude account's email address has no account on the test server.
- [ ] That same address is on the test app's **Test users** list.

*Start the flow*
- [ ] As that Claude account, add the test server to Claude as a custom connector and connect it.
- [ ] When the browser lands on your authorization endpoint, append `&idp_hint=claude` to the URL and load it again. This is the parameter that Claude adds when someone picks **Continue with Claude**. It asks you to sign the person in with Claude and skip your login form.
- [ ] If the endpoint redirects at once, take its URL from the browser's network panel.
- [ ] If you built a **Continue with Claude** page, click its button.

*Confirm what appears*
- [ ] After you sign in with the Claude account, Claude's approval page shows.
- [ ] Your privacy policy and terms appear before the account is created.
- [ ] After approval, your sign-up steps show, if you have them, and then your permission screen.
- [ ] Allowing access brings you back to Claude with the connector connected.

*Finish*
- [ ] Remove the custom connector.
- [ ] Plan the next stage. The dialog box that offers **Continue with Claude** remains off for your listing until you test it with your listing and ask Anthropic to turn it on.